A short or empty page does not mark the end of a Claude Enterprise organization's Plugin list in the Claude API. The `data` array can hold fewer Plugins than the `limit` page size asked for, even zero, with more results still to come:

```json
{"data": [], "next_page": "page_MjAyNi0wOS0xNlQxNDowNTowOVo"}
```

The end is reached when the token is null. Until then, a client of List Plugins (`GET /v1/organizations/plugins`) copies the `next_page` string into the `page` query parameter, whose maximum length is 2048 characters.